When two or more marketplaces list a language server plugin for the same file extension, Claude Code recommends the one from the official marketplace. A recommendation needs two things in the first place: the plugin's language server binary is installed, and a code intelligence plugin for the edited file's extension is listed either in a marketplace the user has added or in the official marketplace that Claude Code registered. These rules decide whether the **LSP plugin recommendation** dialog appears and which plugin it names.